`CLAUDE_CONFIG_DIR`, the environment variable for Claude Code's config folder, can be the reason that `~/.claude/CLAUDE.md` no longer loads. Claude Code 2.1.349, released December 16, 2026, added a notice in VS Code for this case. The notice was shown one time, telling the user that the file had stopped loading because the variable was set.